Running a business process autonomously, with a human in the loop to oversee it, is what sets AI agents apart from traditional AI tools in Anthropic's account. The older tools depend on a person directing them constantly before information becomes action. Anthropic made this case for founders who have more work than hands in "Building AI agents for startups," a Claude Platform article published on November 3, 2025.